**Walkthrough: three gates between a Claude token profile and the first code change**

A document-tagging pipeline runs Claude through Bedrock. Its token profile suggests four cost levers, or candidate changes. None is implemented yet, because each first needs a savings ceiling (its maximum possible saving) so that the shortlist can be put in order. Every lever passes three gates.

**Gate 1: can it ship here?** The engineer checks each lever against current availability on Bedrock. What works on the first-party (1P) Claude API is not assumed to carry over, and the same caution applies to Vertex, Foundry, Claude Platform on AWS, and Claude Models on Google Cloud (Anthropic managed). Suppose one lever turns out to be unsupported. It is never sized. It appears under "skipped" with the availability reason beside it, and three levers remain.

**Gate 2: are both inputs in hand?** A ceiling applies a published expectation to a spend component. The component comes from the pipeline's profile, measured or estimated. The expectation comes from Anthropic's Cost Optimization page, and a per-model figure must be read from a fetched copy. Suppose the fetch failed and the effort lever depends on per-model tradeoff curves. That lever stays on the shortlist as a relative bucket such as "medium", with no number substituted from memory.

**Gate 3: does the entry show its basis?** An estimate and a measurement must look different in the report. The pipeline has app-side `usage` logs only, so any numeric ceiling is written as a percentage of the current bill and does not carry the `measured` label, which belongs to dollar ranges drawn from the usage and cost reports.

The ranked shortlist is then presented, and code edits come after it.